Creating an analysis or a panel from a prompt in TDengine IDMP is handled by the AI skill of the IDMP Plugin, which is listed in the Claude plugin marketplace. Generating recommended questions or panels, inspecting chat sessions, and confirming that AI is available and that usable data exists fall to the same skill. Its name is `idmp-ai`.